Resuming a Claude Code session keeps the decision a mod already made about an attachment, whether it rewrote the attachment or omitted it, and the hook is not consulted a second time. This reuse began in Claude Code 2.1.333, released November 30, 2026. It does not happen when a new mod hooks the attachment event or when `$.ui.invalidate('prompt.attachment')` has been called. The hooks concerned are the `prompt.attachment` hooks.